**Pull request: stream the weather assistant's tool calls**

*What changes.* Our weather assistant now streams its Claude Messages API call with the Anthropic Python SDK. Tool use needs no separate helper: the request goes through `client.messages.stream()`, the same method used for plain text, with `tools` and `tool_choice` added.

```python
import anthropic

client = anthropic.Anthropic()

tools = [
    {
        "name": "get_weather",
        "description": "Get the current weather in a given location",
        "input_schema": {
            "type": "object",
            "properties": {
                "location": {
                    "type": "string",
                    "description": "The city and state, e.g. San Francisco, CA",
                }
            },
            "required": ["location"],
        },
    }
]

with client.messages.stream(
    model="claude-opus-5",
    max_tokens=1024,
    tools=tools,
    tool_choice={"type": "any"},
    messages=[
        {"role": "user", "content": "What is the weather like in San Francisco?"}
    ],
) as stream:
    for text in stream.text_stream:
        print(text, end="", flush=True)
```

*How it reads the stream.* The loop uses `stream.text_stream`, which yields the response text. The SDK's other reading style, `for event in stream:`, yields whole events, so code can tell delta types such as `thinking_delta` and `text_delta` apart. This change only displays text and keeps the simpler loop.

*What reviewers should picture on the wire.* A sample Claude Opus 5 response to this request runs as follows:

1. `message_start`.
2. A `text` block at index 0: its start event, a `ping`, a series of `text_delta` events, and its stop event.
3. A `tool_use` block at index 1: its start event, `input_json_delta` events carrying pieces of the arguments, and its stop event.
4. `message_delta` with `"stop_reason":"tool_use"`, followed by `message_stop`.

*Left for a follow-up.* Tool use also supports fine-grained streaming of parameter values. It is a per-tool option, enabled with `eager_input_streaming` on each tool that should have it. `get_weather` does not enable it in this change.